**Request to the identity team: Entra ID setup for our agent server**

To: identity administrators
From: AI platform team

We run a self-hosted Claude Managed Agents server and want callers to authenticate with OpenID Connect (OIDC) tokens from Microsoft Entra ID. The server reads the groups in each token and maps them to `admin`, `developer`, or `user` through the `roles` list in our settings file. We need three things from you.

**1. An API registration.** Please register the server as an API with the identifier `api://cma-server`, so that clients can request tokens for it. We will put that value in our `audiences` setting, the list of values that a token's `aud` claim can carry.

**2. A decision on groups.** Entra ID drops the `groups` claim when a person is a member of many groups, and that person would match none of our `roles` entries. Choose whichever you prefer to maintain:

- Emit only the groups assigned to this application.
- Assign app roles to people. We then set `groups_claim: roles`, and the server uses app roles in place of groups.

**3. Exact names for administrators.** We map `admin` to exact names, without patterns. Please keep the membership to people trusted with every user's MCP tokens, because an administrator can start a session that uses any user's vault.

One item is on our side. Entra ID gives a person a separate `sub` for each client application, so someone who calls the server from two applications would be recorded as two creators. Our issuer entry will include this line to prevent it:

```yaml
subject_claim: oid
```